The Anthropic sales team, reachable at `https://claude.com/contact-sales`, handles requests for zero data retention (ZDR) on the Claude API. This refers to Legacy ZDR, the arrangement that keeps prompts and responses from being stored at rest after the API response is returned, except where needed to comply with law or combat misuse. The sales route is the one given for the Claude API; on Claude Platform on AWS, the contact is your Anthropic account representative.